Halfway through a busy afternoon, a data analyst on Ubuntu wants Claude to take over a lengthy task and sees "Cowork requires the `vhost_vsock` kernel module". He wants the quickest way to get going today.

Cowork is the part of the Claude desktop app for longer agentic work; on Linux, where the app is in beta, it runs inside a virtual machine and needs this kernel module loaded. One command loads it:

```bash
sudo modprobe vhost_vsock
```

He then restarts the app, since it checks Cowork's requirements only at launch. The command lasts for the current boot only. To have the module load on every boot, he would run `echo vhost_vsock | sudo tee /etc/modules-load.d/vhost_vsock.conf`.